**Before writing your own review prompt**

Diego is new to Claude Code and has started drafting long prompts for reviewing code and chasing bugs. A colleague suggests he check what already ships with the tool.

Claude Code includes bundled skills such as `/doctor`, `/code-review`, `/batch`, `/debug`, `/loop` and `/claude-api`. Diego invokes one by typing `/` followed by the skill name:

```
/code-review
```

Claude also invokes some bundled skills automatically when they are relevant.

Bundled skills differ from most built-in commands in how they run. They are prompt-based: a bundled skill gives Claude detailed instructions and lets it orchestrate the work with its tools. Most built-in commands execute fixed logic directly instead. In the commands reference, bundled skills appear alongside built-in commands, marked **Skill** in the Purpose column.